Sampling in the Model Context Protocol (MCP) lets a server obtain language model output through its client, and it has been deprecated since protocol version `2026-07-28`. The deprecation carries two recommendations. New implementations **SHOULD NOT** adopt Sampling. Existing implementations that already use it **SHOULD** migrate to integrating directly with LLM provider APIs instead of routing generation requests through the client.